**Why do my colleague and I have different model lists for Claude's classifier refusals when we're both on Microsoft Foundry?**

Check how each deployment is hosted, because Foundry has two lists for Messages API classifier refusals (responses with `stop_reason` set to `refusal` after a safety classifier declines). Microsoft Foundry (hosted on Azure) covers five models: Claude Opus 5.5, Claude Opus 5, Claude Sonnet 5.6, Claude Sonnet 5.5 and Claude Haiku 5.5. Microsoft Foundry (hosted on Anthropic) covers those five and seven more: Claude Opus 5.6, Claude Fable 5.2, 5.1 and 5, and Claude Mythos 5.2, 5.1 and 5. The status is Available under both hostings.